**`connector_request_blocks` returns 404 for every connector I try. Does this endpoint even exist?**

*I've triple-checked the URL and the IDs, and I'm starting to think I imagined the whole thing. Any ideas?*

Check your headers first. Every request to the Claude API's Set Connector Request Block endpoint, `POST /v1/organizations/connector_request_blocks/{directory_connector_id}`, must include this beta header:

```
anthropic-beta: ce-connectors-2026-09-16
```

Without it, the response is `404`, exactly as if the endpoint did not exist. The header is needed because the Connectors API is in beta, and it is available to Claude Enterprise organizations only. If the header is present and you still see `404`, the connector may be one that the connector directory doesn't list and show to your organization, which returns the same status.